**Q: My understanding is that Spotify's chief architect only credits AI agents with speeding up work he could already do. Is that accurate?**

No, he claimed more than speed. Niklas Gustavsson, Spotify's Chief Architect and VP of Engineering, told Boris Cherny in Spotify's Office Hours interview that he saw two gains from AI coding agents. He is more productive, in the sense that he can bring more value from the work he does, and he can also solve problems that he "really couldn't solve before." His example was unfamiliar code: "I can jump into code bases that would have taken me days or weeks to get into before and be contributing things that I just could not do before." He called this amazing for him and noted that it will look different for different people.